Where a credential was created matters when a Claude Managed Agents client sends its vaulted key in the request body and the service refuses to authenticate it. An `environment_variable` credential made in the Console substitutes the secret into headers only unless told otherwise, so the opaque placeholder in a form or JSON field goes out literally. An API create that omits the setting would have enabled both locations. Two fixes exist: tick the Console form's body injection option, or `POST` the credential with `{"injection_location": {"body": true}}`.